**What logic should handle `scan_unavailable` in a review pipeline?**

*Our job re-downloads a plugin version whenever its scan result changes. I'm unsure whether `scan_unavailable` from the Claude Enterprise Plugins API counts.*

It depends on the pattern. If every scanned plugin in a response reads `scan_unavailable`, results might simply be unavailable. For that run, skip the `content_scan` tests on those plugins, and do not count the reading as a change that triggers a fresh download for review.

Flag a plugin in two other situations: when it reads `scan_unavailable` while other plugins do not, and when it reads that way several runs in a row. Detecting the second case means your job has to remember earlier runs' results.